**Fanning work out across many agents**

*Question:* We want to split a large codebase review into pieces and have a whole team of Claude agents take them on. Does the platform have something for this, and what should I set up before starting?

*Answer:* Look at dynamic workflows in Claude Managed Agents, which is in beta and not available on every platform. A dynamic workflow has many agents working through a job's pieces in phases, which fits a team of agents or work that fans out. Give the session a budget, because every agent in a run consumes tokens. The budget's amount is expressed in cents, so "500" means $5. For the code itself, Managed Agents needs the files uploaded or a GitHub repository mounted.